**Q: I've always shrunk `max_tokens` so that prompt plus `max_tokens` stays under the context window, or the Claude API rejects the call. Is that still necessary on newer models?**

Not to get the request accepted on Claude 4.5 models and newer. Those models take the request even when input tokens plus `max_tokens` add up to more than the context window. Should generation actually hit the window limit, it ends and the response carries:

```
stop_reason: "model_context_window_exceeded"
```

Check for that stop reason, since it means the output was cut off by the context window. The rejection you remember is how models earlier than Claude 4.5 behave by default: they return a validation error. On every model, input that alone exceeds the window still gets a 400 `invalid_request_error` ("prompt is too long").